**What to add to a build file for the Java MCP weather server**

Turning a newly bootstrapped Spring Boot project into the Java Model Context Protocol (MCP) weather server takes two additions to the build file, one from the `org.springframework.ai` group and one from `org.springframework`. A Gradle build lists them like this:

```groovy
dependencies {
  implementation "org.springframework.ai:spring-ai-starter-mcp-server"
  implementation "org.springframework:spring-web"
}
```

Maven users supply the same coordinates as groupId and artifactId elements. Under either build tool, the artifacts needed are `spring-ai-starter-mcp-server` and `spring-web`.